After a wrong model name has earned a 404 Not Found from the Claude API, there are two kinds of value to put in its place. One is the exact model ID, taken from the models documentation and not typed from memory. The other is an alias, and `claude-opus-5-6` is an example of one. Both belong in the request's `model` parameter. If the 404 continues with a correct value, the organization may not have access to that model.